Creators who want a guided look at their own way of working can find one on Claude Academy, in the course "AI Fluency for Creative Work". One lesson there covers Description and Discernment: putting a practice into words and turning those words into standards for evaluating work. The lesson's video runs 9 minutes and asks creators to examine their own creative practice. Its title is "Description and Discernment for Your Practice".